To save disk space, a photo archivist had always given one large scan two names in different folders. When she asked Claude to do the same in a folder she had connected to Cowork in Claude Desktop, the command failed.

A second name for the same file is a hard link. Claude Desktop v7.37095.0 (2026-11-24) changed Cowork's shell commands to refuse new hard links in connected folders:

- `ln`, `cp -l` and `git clone --local` fail in those folders.
- `cp -a`, `rsync -H`, `tar x` and a `mv` into one of those folders report an error and bring only one name of each hard-linked file.

The fix is to copy the file instead of linking it. If she unpacks an archive containing hard-linked scans with `tar x`, only one name of each arrives, so she copies the file to create the others.